The head of a sales operations team wants a program that enters his reps' Zoom calls on its own and responds to what is said while the call is still going. The Zoom plugin for Claude has several slash workflows, and he is unsure which one fits.

The fit is `build-zoom-bot`, a skill in the partner-built Zoom plugin in Anthropic's `anthropics/knowledge-work-plugins` repository. It is meant for automation that joins meetings programmatically, captures media, processes live media or transcripts, or reacts to live session data. It also applies to projects that combine Zoom's Meeting SDK, RTMS, and backend services. Meeting SDK and RTMS are the two Zoom technologies that the skill treats as the core way to implement a bot.

His idea matches two of those cases, joining by program and reacting to live data, so he starts with `/build-zoom-bot`.